Background noise can make Claude cut in while you are still speaking. A quieter room helps, as do shorter pauses between thoughts and push-to-talk, the option in which you hold a button to talk and release it when done. When the trouble is that Claude mishears you, quiet surroundings or push-to-talk are again the first step, followed by checking that the device grants Claude microphone permission and speaking clearly at your usual speed. Both sets of steps are troubleshooting for voice mode in the Claude apps.